Nearly 30 minutes saved on each update of a large batch of ad creatives across multiple aspect ratios, for roughly 45 minutes to an hour of building time: these are the figures Anthropic's January 2026 article gives for a tool made by one of its growth marketers. The tool is a Figma plugin for generating ad variations, and Austin Lau built it using Claude Code.